**Simplest first calls to try against the Anthropic Admin API?**

*Total beginner with it. I'm prototyping in Python, though the final tool may be TypeScript.*

Read your organization's info, then create a workspace:

```python
org = client.beta.organization.retrieve()
ws = client.beta.organization.workspaces.create(name="Production")
```

The first call fetches details about the organization. The second returns the new workspace, and `ws.id` is what you pass to later calls such as adding a member. You need an SDK release from August 26, 2026 or later.

Porting is mostly respelling, because each operation keeps the same shape in every SDK language. TypeScript also starts from `client.beta.organization`, with camelCase sub-resources such as `apiKeys`, and Go fetches organization info with `Organization.Get(ctx)`.